Forty exchanges into a mock interview, a job-coaching app is still sending Claude every earlier question and answer, and its developer wants that history processed once instead of on every turn.

Prompt caching in the Messages API lets the API resume from a prefix of the prompt that it has already processed. With explicit cache breakpoints, the app adds `cache_control` to the final block of the final message on each turn. The system looks up the longest previously cached sequence of blocks on its own and uses it for the follow-up message.

With the Python SDK:

```python
response = client.messages.create(
    model="claude-opus-5-6",
    max_tokens=1024,
    messages=[
        # ...interview so far
        {
            "role": "user",
            "content": [
                {
                    "type": "text",
                    "text": "My biggest project was a billing migration.",
                    "cache_control": {"type": "ephemeral"},
                }
            ],
        },
    ],
)
```

On the next turn, the marker goes on the newest final block, so the conversation is cached incrementally.